Three tools, `search`, `get-doc` and `get-compat`, make up the tool list of a Claude marketplace connector built around MDN's web platform documentation and Browser Compatibility Data, which its listing says it searches and retrieves in up-to-date form. That connector is the official MDN Claude Connector, shown in the marketplace under the name MDN.